A research nonprofit already added a remote MCP connector on claude.ai for its grants tracker. The admin wants Claude Tag to use that tool too, and the tool works by signing in, with no API key to paste.

In Claude Tag's custom connector form, the **MCP Connector** credential type fits. It is an OAuth sign-in to one of the providers in the picker or to a remote MCP connector that the organization has added on claude.ai. The admin signs in once, and the agent acts as that account. For a remote MCP connector, fixed headers can be sent instead of signing in.

The type has a limit: **MCP Connector** can't connect other OAuth APIs.